**Q: What is the TRES Finance plugin, and where do its files live?**

The TRES Finance plugin is the official plugin from TRES Finance (tres.finance) for Claude Code. Its README describes its scope as blockchain accounting workflows, ledger management and transaction analysis. The files are on GitHub in the repository anthropics/claude-plugins-community, inside the `tres-finance-plugin` directory. That directory has a `.claude-plugin/` folder holding `plugin.json` (plugin metadata and userConfig) and `marketplace.json` (the marketplace listing), plus a `skills/` folder with one subfolder per skill, such as `tres-tx-story` for transaction flow diagrams and explanations or `tres-recon-gaps` for reconciliation gap resolution.